An agent built on the Claude API with `claude-sonnet-5-6` begins a run by calling several tools per turn, then drifts toward one call at a time. The stored message history is the first place to look. If the application appended a new user message whenever a tool finished, that pattern has been teaching Claude to steer away from parallel calls. The problem is incorrect tool result formatting: one `tool_result` per user message where all of a turn's results belong together. It is the most frequent reason parallel tool use stops appearing.